**Python snippet for the open spend-limit requests in a Claude Enterprise org?**

Filter the Spend Limits API's increase requests on the `pending` status, which marks the ones still awaiting admin action, then loop over the result:

```python
import anthropic

client = anthropic.Anthropic()

increase_requests = client.beta.organization.spend_limits.increase_requests.list(
    status=["pending"], limit=50
)

for increase_request in increase_requests:
    print(f"{increase_request.id}: {increase_request.status}")
```

In the Python SDK, `status` is passed as a list, and each item exposes its `id` and `status`. An increase request is what a member creates with **Request more usage** in claude.ai. The call needs an Enterprise Admin API key with the `read:spend_limits` scope, and it's available to Claude Enterprise organizations, not Claude Platform (Claude Console) ones.